**A second connection is refused**

Suppose a customer's Claude organization is already tied to one user profile of an app, and someone tries to tie it to another. Or a profile tied to one organization is sent for approval by a different one. Linked billing in the Claude Platform OAuth beta refuses both, because organizations (per app) and profiles each hold a single connection at a time. The response indicates the conflicting side through the opening of `error_description` without identifying the connected profile, and its code is `user_profile_already_linked`.